Who holds what when a customer links to your product for billing? With Claude Platform OAuth, a beta service, your side keeps the app registration (the OAuth app), the record representing that customer (a user profile), and the non-human account your back end uses to bill them (the operator service account). All of these belong to your company's organization account with Anthropic. The customer has a separate organization account of its own, and that account is what gets linked. Each of the two accounts is called a Claude organization.